"Writing an AI diligence statement" is part of the AI Fluency collection on Claude Academy, where it is listed under "Understand how AI behaves". It teaches how to create disclosures of AI use in one's own work, and it names two qualities for those disclosures: they should be transparent and they should be specific.